A reader of a discounted cash flow (DCF) model should be able to see why key inputs were chosen, where each number originated, how any unusual method works, and which areas have limited visibility. Those four points match the documentation best practices named "Document all assumptions", "Cite data sources", "Explain methodology" and "Flag uncertainties". They appear in the dcf-model skill, which Anthropic publishes inside the model-builder plugin of its anthropics/financial-services repository on GitHub.